Kenji notices that Claude often calls the linter with the wrong command, and rejecting it each time is slow. He would sooner have the command corrected on the way through.

A few Claude Code hook events can rewrite content as well as allow or block it. `PreToolUse` replaces a tool's arguments before it runs through `updatedInput`, placed directly under `hookSpecificOutput`. `PermissionRequest` also uses `updatedInput`, but nests it inside the `decision` object:

```json
{
  "hookSpecificOutput": {
    "hookEventName": "PermissionRequest",
    "decision": {
      "behavior": "allow",
      "updatedInput": {
        "command": "npm run lint"
      }
    }
  }
}
```

After a tool has run, `PostToolUse` can replace its result with `updatedToolOutput`, which would let Kenji trim noisy lint output. That field has limits in a Cowork cloud session.